Do two of the requested tools change the same data? Does one alter something outside the conversation? Must one step finish before another begins? These questions, about shared state, side effects and ordering requirements, help a Claude API developer decide how to run multiple tool calls that Claude returned in a single turn. A yes to any of them means sequential execution, one call after another, might be the better choice over concurrent execution.